**What happens to tools a skill doesn't list**

Claude can still edit or write files during an Agent Skill in Claude Code even when the skill's frontmatter names only `Read, Grep, Glob, Bash`. Such an edit is handled like any other tool call, under your usual permission settings. The reason is that the field holding that list, `allowed-tools`, grants advance approval and removes no access. Leaving `allowed-tools` out of SKILL.md altogether means no tool gets advance approval, so Claude's normal permission model governs all of them.